### Guaranteeing that Claude's script uses one specific tool

*How do I make sure a given tool gets called from inside the code run? `tool_choice`, I assume.*

`tool_choice` has no such power. On the Claude API, programmatic tool calling (Claude invoking your tools from code, with the code execution tool at `code_execution_20260120` or later) can't be forced for a particular tool that way.

Trying it can also fail the request. Each tool's `allowed_callers` field lists who may call it, and if `tool_choice` names a tool whose list omits `"direct"`, you get HTTP 400 with `invalid_request_error`. You have two exits. One is to permit direct calls as well:

```json
"allowed_callers": ["direct", "code_execution_20260120"]
```

The other is to take the tool out of `tool_choice` and leave Claude to call it from code.